# Lab: adapting a cURL script for Claude Platform on AWS

**Starting point.** You have a shell script that calls the first-party Claude API. Its endpoints remain valid on Claude Platform on AWS. Three things change: the base URL, the authentication method and one added header.

**Step 1. Swap the host.** The base URL's hostname is `aws-external-anthropic.{region}.api.aws`. This lab uses `us-east-2`.

**Step 2. Sign the request.** SigV4 is AWS request signing, and cURL's `--aws-sigv4` option follows the pattern `aws:amz:<region>:<service>`:

```text
--aws-sigv4 "aws:amz:us-east-2:aws-external-anthropic"
```

**Step 3. Identify your credential type.** Temporary credentials, such as those from an IAM role, SSO or STS, also require the `x-amz-security-token` header. With long-term IAM user credentials, leave that header out. This decision is yours only in cURL, since the SDK clients make it from the credential source.

**Step 4. Name the workspace.** Add `anthropic-workspace-id` to every inference or resource request, which includes calls to the Messages API, Models API, Files API and Claude Managed Agents endpoints. Any Admin API call in the script can go without it.

**Step 5. Break it on purpose.** Change the region in the signing value to `us-west-2` while the URL still says `us-east-2`. The response is a generic signature-rejection error. Restore the region, then misspell `aws-external-anthropic` in the signing value. This mismatch also produces a generic rejection.

**What to record.** Neither failure states its cause. When a signature is rejected, compare the service name with `aws-external-anthropic` and the signing region with the region in the URL.